Hana's Apple silicon Mac still runs macOS 13. She wants Claude to execute her ecology scripts locally, but the switch for direct execution that her labmates describe isn't in her app.

Claude Science normally runs code on a Mac in a virtual machine. When an Apple silicon Mac can't run that virtual machine, as on macOS 13, the **Run directly on this Mac** switch is absent. With Claude desktop app version 19.39161 or later, the chat instead offers to run code directly, meaning in a sandbox where files are less protected than in the virtual machine.

If Hana accepts and later changes her mind, she undoes the choice by turning off **Let Claude Science run code on this computer**. If code doesn't run on macOS 13, updating to macOS 14 or later lets her use the virtual machine.